**`/claude-api cost-optimize`**

`/claude-api cost-optimize` profiles spend once the design has settled, according to the `single-agent-loop` skill in Anthropic's single-agent-loop-kit repository. The timing is part of the description: the skill ties this profiling to a settled design. That skill takes a codebase where a router delegates to subagents and moves it in stages toward one agent loop, and this command is among the six that its steps hand off to.

```
/claude-api cost-optimize
```